Claude Code can be routed away from `api.anthropic.com` in several ways. `CLAUDE_CODE_USE_BEDROCK` (Amazon Bedrock), `CLAUDE_CODE_USE_VERTEX` (Google Cloud's Agent Platform) and other `CLAUDE_CODE_USE_*` variables select a provider. `ANTHROPIC_UNIX_SOCKET` passes requests to a local socket, and `ANTHROPIC_BASE_URL` can name a different host. An enterprise cloud gateway sign-in through `/login` also counts, and it leaves no variable to unset. Each of these prevents Remote Control, although a custom base URL did not do so before v2.1.196.